Stock counts for a craft brewery's kegs sit in the company's own database, and its sales agent keeps guessing at availability. Claude Managed Agents solves this with a custom tool, a function that the brewery's application runs when the agent calls it. The tool is an entry in `tools` with `"type": "custom"`, a `name`, a `description`, a JSON Schema `input_schema` and a `permission_policy`:

```json
{
  "tools": [
    {
      "type": "custom",
      "name": "get_keg_stock",
      "description": "Look up how many kegs of a beer are in stock.",
      "input_schema": {
        "type": "object",
        "properties": {
          "beer": { "type": "string", "description": "Beer name" }
        },
        "required": ["beer"]
      },
      "permission_policy": { "type": "auto" }
    }
  ]
}
```

Naming has limits. A name that starts with `mcp__` or `ant__`, or that matches a built-in agent tool such as `read` or `grep`, makes the request fail with a 400.